**Our platform team wants a list of egress exceptions, by pod label, for the MCP tunnel chart. The cluster is default-deny. What do I send them?**

Besides the tunnel pods, the Claude Enterprise MCP tunnel Helm chart has other pods whose rules you write yourself under default-deny egress. Select them by the `app.kubernetes.io/component` label:

- **`setup`**: allow DNS, the Kubernetes API server, and one outbound path, which is either `api.anthropic.com` on port 443 or your forward proxy.
- **`cert-renew`**: allow DNS and the Kubernetes API server.

The `cert-renew` list has just those two items. Of these two labels, only `setup` needs a rule for `api.anthropic.com` or the forward proxy.